While planning a rewrite of his team's Model Context Protocol (MCP) client library, Olu read the proposal that drops the opening handshake and expected it to explain what happens to session tracking too. It didn't, and he nearly concluded that sessions were staying.

Two complementary proposals divide the work. SEP-2575 removes the `initialize` handshake and carries the protocol version and capabilities on each request, but it explicitly defers session removal. That part belongs to SEP-2567 (Final, created 2026-03-11), which removes sessions and the `Mcp-Session-Id` header. Together, the two make MCP stateless at the protocol layer.

For his plan, Olu traces handshake changes to SEP-2575 and session or header changes to SEP-2567. SEP-2567 does not reflect protocol changes made after it was finalized, so the current MCP specification and its changelog hold the authoritative requirements for his implementation.